A water count tapped into a widget on an iPhone won't appear in the same widget on an iPad, and the iPhone's backups don't hold it either. That is how Home Screen widgets made by Claude for iOS (a beta for Pro, Max, and Ultra) treat entered data such as counts, streaks, and lists: it is stored on the device where it was entered. On-device storage doesn't prevent sending, though. An allowed site, a connected app, or Claude can receive this widget data from the widget.